Hunting for a product photo and retyping a price incorrectly are the two steps where small business owners give up on a social post, according to Anthropic's guidance for its small-business plugin. Connecting Shopify removes both, because the store's photos, titles, descriptions and prices then pass directly into captions and design fields. This claim opens the Shopify reference of the social-content-engine skill, published in the anthropics/knowledge-work-plugins repository on GitHub.